**How long can a tool search query be?**

*I saw an `invalid_tool_input` error from tool search on the Claude API and suspect the pattern was too long. What are the maximums?*

The maximum depends on the kind of search. The tool search tool, which Claude uses to find tools in your catalog and load them on demand, accepts regex patterns of up to 200 characters. BM25 queries get more room, up to 500 characters.

Your suspicion is plausible. A regex pattern over the 200-character limit produces the `error_code` value `invalid_tool_input`, although a malformed regex does too. This error arrives in the body of a 200 response as a `tool_search_tool_result_error`, so look at its `error_message` field for the details.